**OAuth 2.0 JWT bearer and OAuth 2.0 client credentials in Claude Tag**

**OAuth 2.0 JWT bearer** and **OAuth 2.0 client credentials** are two options in the **Credential type** field of a Claude Tag custom connector. A connector gives Claude its own credential for a tool so it can act in that tool from Slack channels. Both options are for server-to-server OAuth, and the admin selects the one that matches how the service authenticates. Salesforce uses **OAuth 2.0 client credentials**.